**Feasibility sheet: requested features for a scheduled task dashboard**

A team proposes an internal dashboard for scheduled tasks, built on the Claude Compliance API. The session endpoints it would call are read-only, are available only to Claude Enterprise organizations, and cover some products in beta. A session is a single conversation with Claude, and the remote session list returns those that run in the cloud.

| Requested feature | Supported? | Reason |
| --- | --- | --- |
| Show all scheduled tasks | No | No endpoint lists scheduled tasks. |
| Open one task's details | No | No endpoint retrieves a task. |
| Remove a task from the dashboard | No | No endpoint deletes a task. |
| Show a history of task changes | No | The Activity Feed does not record task creation, edits, or deletion by a user. |
| Alert on a feed event when a task's sessions are deleted | No | The Activity Feed does not record those deletions. |
| Restore sessions of a deleted task | No | They cannot be recovered through the Compliance API. |
| Show transcripts of Cowork cloud runs | Yes | The remote session list returns those runs until they are deleted. |

Several of the refusals compound one another. A user can delete a task at any time, which deletes all the sessions that its runs started. The dashboard would find no feed entry for either event, and it would have no task endpoint to query for confirmation.

What remains buildable is a viewer for run transcripts. To display a transcript after its task is gone, the viewer has to read from a copy that was exported before the deletion.